An agent in Claude Managed Agents can have the agent toolset and an MCP server's tools together, with both web tools switched off and `auto` as the toolset's default permission policy. In the Ruby SDK this takes two entries in `tools`. The MCP side is an `mcp_toolset`. The policy and the web switches go in `default_config` and `configs` on the entry of type `agent_toolset_20260401`.

```ruby
client.beta.agents.create(
  name: "GitHub Assistant",
  model: :"claude-opus-5-6",
  mcp_servers: [{type: "url", name: "github", url: "https://api.githubcopilot.com/mcp/"}],
  tools: [
    {type: "agent_toolset_20260401",
     default_config: {permission_policy: {type: "auto"}},
     configs: [{name: "web_fetch", enabled: false}, {name: "web_search", enabled: false}]},
    {type: "mcp_toolset", mcp_server_name: "github"}
  ]
)
```